**Q: I need total cost per employee including benefits and bonus, and bonus depends on seniority. Can Claude handle that logic across tabs?**

Claude for Excel handled that case in Claude Academy's HR headcount planning tutorial, using this prompt:

```
Add a column that calculates the fully-loaded cost per employee using the rates on the Assumptions tab.
```

Claude wrote formulas that pull benefit rates from the Assumptions tab and apply a different bonus percentage by job level: 10% for ICs, 15% for managers and 20% for directors. Those percentages belong to the tutorial's example workbook. The column held real Excel formulas instead of static values, so it updates automatically if the assumptions change. Claude for Excel is available on all paid plans.